**Our deploy script treats a successful agent update as proof that the new model is good to go. Is that enough of a check?**

No. With Claude Managed Agents (beta), the update can succeed while the model remains unusable. If the new model has a data retention requirement and your workspace doesn't meet it, the problem surfaces later: sessions report a `session.error` event when they call the model.

Verify three things about the workspace before the script updates the agent:

- It can use the new model.
- Its rate limits for that model are high enough.
- It meets any data retention requirement that the model has.

Running your typical tasks on a copy of the agent that uses the new model is also part of preparing, and it exercises the model calls that the update alone doesn't.